**`Input` and `Select` elements in Claude Code mods**

`Input` is a text field. When the user presses Enter, it calls the mod's `onSubmit` callback with the text. It takes props such as `key`, `label`, `placeholder`, `value`, and `submitLabel`, and setting `rows` to 2 or more makes it hold several lines. `Select` is a dropdown. Both elements work in the terminal, the Desktop app, and VS Code.

```javascript
Input({
  key: 'new-note',
  label: 'Note',
  placeholder: 'Type a note and press Enter',
  value: '',
  submitLabel: 'add',
  onSubmit: addNote,
})
```